Claude Managed Agents for Amazon Bedrock and Claude via AWS AI Factories are two ways to build with Claude on Amazon Web Services (AWS). Anthropic presented them together in an enterprise announcement called "New ways to build with Claude on AWS." By Anthropic's description, the two offerings give customers more choice in how they build agents and in where they deploy Claude.